**Cheat sheet, please: the ephemeral cache marker for tool results in Go, Java, PHP and Ruby?**

Each Anthropic SDK writes the `cache_control` marker, which enables prompt caching on a tool result, in its own way when you use the beta tool runner that runs Claude's tool calls automatically:

- Go: `anthropic.NewBetaCacheControlEphemeralParam()`, assigned to a text block's `CacheControl` field
- Java: `BetaCacheControlEphemeral.builder().build()`, passed to `.cacheControl(...)` on a text block builder
- PHP: `'cache_control' => ['type' => 'ephemeral']`, as a key in a `tool_result` array you build yourself
- Ruby: `block[:cache_control] = {type: "ephemeral"}`, assigned to a `tool_result` block the runner already appended

Placement differs too. Go and Java put the marker on the inner text block, because their runners cannot currently set it on the outer `tool_result` block.